Ingrid runs IT for a small coastal agency. Her team built a tide-table lookup that anyone on staff can query with no login, and she wants Claude to use it. The setup form asks how Claude should prove who it is, and she has no token or account to offer.

In Claude for Government she is adding a connector, which links Claude to a service's Model Context Protocol (MCP) server. Its **Authentication** setting selects how Claude proves who it is to the server. **None** is the option for a server that needs no sign-in, so it fits the tide-table lookup. Ingrid goes to **Settings > Config**, opens the **Connectors** card, clicks **Add connector** and selects **None**. If the server asks for sign-in anyway, for instance because her team adds a login later, Claude Desktop lets each member sign in.